A backend developer at a shipping company gets a bug report: when a client asks his MCP server about a job ID that never existed, the server replies with an empty success. He wants to know the correct reply.

SEP-2663, the Final-status MCP Tasks Extension proposal created 2026-04-27, assigns JSON-RPC error `-32602` (Invalid params) to an invalid or nonexistent `taskId`. The strength of the rule depends on the method. For `tasks/get`, which polls a task, servers MUST return the error. For `tasks/update` and `tasks/cancel`, servers SHOULD return it.

```json
{
  "jsonrpc": "2.0",
  "id": 70,
  "error": {
    "code": -32602,
    "message": "Failed to retrieve task: Task not found"
  }
}
```

He fixes `tasks/get` first, since that case is mandatory, then applies the same code to the other two methods. Because the SEP does not reflect later protocol changes, he also checks the current specification.